Before adopting permission policies to control an agent's tool calls, know the terms that come with them. Transcripts remain until you delete them, because sessions are stateful resources. Zero data retention (ZDR) eligibility is absent, apart from self-hosted Managed Agents under Legacy ZDR. Availability is beta everywhere: Claude Models on Google Cloud (Anthropic managed), Claude Platform on AWS, the Claude API, and Amazon Bedrock, where some behavior differs. These terms belong to Claude Managed Agents, whose beta header is `managed-agents-2026-04-01`.